**Q: We pipe Claude telemetry to our own monitoring stack over OpenTelemetry. I figured it's just metrics, and that it's under the BAA since it still works with the HIPAA configuration. Correct?**

Both assumptions are mistaken. OpenTelemetry export to your own monitoring tools stays available when a Claude Enterprise organization applies the HIPAA configuration to Claude Code and Cowork (local mode, on members' own computers), but the Business Associate Agreement (BAA) doesn't cover it. The data you export is your organization's responsibility.

The export can also hold more than metrics, because Cowork events include session content by default. That content can be left out of the events. Protected health information should be processed only with features that the BAA covers, and this export isn't one of them.